**When a GitHub organization permits only listed actions: Claude Security**

Some GitHub organizations restrict workflows so that only listed actions may run. Under that restriction, `actions/upload-artifact`, `oven-sh/setup-bun` and `anthropics/claude-code-action` all have to be allowed as well. Allowing those three is the second prerequisite, after setting up authentication, for using the GitHub Action of the Claude Security plugin for Claude Code.